Last year a finance director at an engineering firm capped the company's add-on Claude spending at $10,000. With the Standard and Premium seats about to be replaced, she assumes that the cap will keep covering only those add-on charges.

It won't. In the Claude Enterprise seat migration, an org-level spend limit on usage credits carries over, but afterward it applies to all consumption, not just usage credits. The same $10,000 then has to cover everything the organization uses.

The org-level limit is the hard ceiling for spend controls: when it is hit, all users lose access. She may therefore want to increase the limit before migration, especially if it was set to a low cap. The setting is managed in Organization settings → Usage.